**Q: How did Kai evaluate models, and why did Claude win?**

Kai, a cybersecurity startup, ran side-by-side tests on representative tasks from Continuous Threat Exposure Management (CTEM), the process of identifying, prioritizing, validating, and remediating exposures. The team measured six things: extraction accuracy, schema compliance, hallucination rate, latency, cost, and how much human cleanup each result required.

Consistency is the reason that co-founder and CTO Damiano Bolzoni gave. "What stood out about Claude was its consistency," he said. "The combination of analysis, depth, and instruction-following held up across the volume and variety of inputs our customers bring to the platform every day."